Strict tool use is a Messages API feature that makes Claude's tool input match the JSON schema the developer gave for the tool. The developer turns it on. Tool input here means the values Claude supplies when it calls a developer-defined tool, which the developer's code then runs. The Claude Academy course "Tool use with the Messages API" teaches strict tool use among its ways of improving tool use that already works.